**Q: Must the key be US-hosted for CMEK on Claude Platform?**

No. Your customer-managed encryption key (CMEK) can be outside the US. The trade-off is speed: on Claude Platform and Claude Enterprise, Anthropic processes all encryption operations in US regions, so a key in a non-US region comes at some cost in latency. Every wrap or unwrap of a data key (the keys that encrypt your stored data) is a round trip to your key management service (KMS).

To keep the delay down, look at Anthropic's CMEK setup page for your KMS, whether that's AWS KMS, Google Cloud KMS, or Azure Key Vault. Each page names the lowest-latency regions.